**Slow tasks, fast tool**

A task that takes 38.37s is not necessarily waiting on its tool. For the pH problem, the agent's 16 calculator calls each logged a timing near 0.0001, and the same held for the sphere task (20.41s) and the standard deviation task (28.69s). Tool execution contributed almost nothing to those totals. Comparing the task-level Duration with the per-call `durations` under Tool Calls reveals this in the sample report of the Claude Cookbook's "Tool evaluation" Python notebook from September 10, 2025, which configures its agent with `claude-sonnet-4-6`.